**Q: If Square shows zero for an item, that means it's out of stock, doesn't it? I'm trying the inventory planner in Anthropic's Small Business plugin.**

A: Not necessarily. The plugin's inventory-planner skill warns that Square inventory tracking is often only partially enabled, so some items may have no real count behind them. The skill therefore checks which items actually have counts before treating a zero as a zero. Apart from that caution, the skill describes Square data as having the same shape as Shopify data under different names. Sales come from transactions, and stock comes from the item catalog inventory counts.